If a draft from Claude has the right structure but too much detail, the person can say which parts succeeded and which fell short, restate the request more precisely, and ask for further versions until the result satisfies them. Claude Academy's AI Fluency Framework places this feedback, adjustment and iteration in the Description-Discernment loop, between Discern and Integrate, under the name Refine.